Six, nine and thirteen are the numbers of required virtual methods in the Zoom Windows Meeting SDK for Auth, Meeting and Custom UI respectively, summarized as "Auth(6) + Meeting(9) + CustomUI(13)". Leaving any of them unimplemented leads to abstract class errors. The complete lists, along with advice on preventing those errors, are kept by the partner-built Zoom plugin's zoom-meeting-sdk-windows skill (anthropics/knowledge-work-plugins) in `references/interface-methods.md`.